`configs/production.json` is an example of a Workload Identity Federation profile, a named configuration file read by the Anthropic SDK and the `ant` CLI. The federation rule ID, service account ID, and identity token location sit inside `authentication`. The organization, workspace, and base URL are top-level fields.

```json
{
  "version": "1.0",
  "authentication": {
    "type": "oidc_federation",
    "federation_rule_id": "fdrl_...",
    "service_account_id": "svac_...",
    "identity_token": {
      "source": "file",
      "path": "/var/run/secrets/anthropic.com/token"
    }
  },
  "organization_id": "00000000-0000-0000-0000-000000000000",
  "workspace_id": "wrkspc_...",
  "base_url": "https://api.anthropic.com"
}
```